**I maintain an MCP client. After a user goes through a URL elicitation, say an OAuth page, do I need to swap in a new token or handle the credentials?**

No. In URL mode elicitation under the Model Context Protocol (MCP) specification version 2026-07-28, your client's bearer token remains unchanged. The server is obtaining sensitive information or third-party authorization on the user's behalf, and that exchange happens out of band, away from your client.

Your client's only responsibility toward that interaction is to give the user context about the URL the server wants opened. In practice, the client must make clear which server is asking, clearly display the target domain or host, and get the user's consent before navigating, with clear options to decline or cancel.